Request and response shapes in the Claude API are independent of the tokenizer, the component that splits text into tokens. Claude Haiku 5.5 uses a newer tokenizer than Claude Haiku 4.5, and that change leaves the shape of both requests and responses as it was. Quantities measured in tokens do change, by about 30 percent upward for the same text, depending on content. Claude Haiku 5.5 has other changes that affect code, such as responses that can begin with `thinking` blocks, but those do not come from the tokenizer.